**The `anthropic_beta_workspace` data source in the Anthropic Terraform provider**

The Anthropic Terraform provider, installed from the source address `anthropics/anthropic` and currently in public beta, manages an Anthropic organization and its Claude Managed Agents resources as code. Among its data sources is `anthropic_beta_workspace`, which represents a workspace together with the arguments that are still in beta. The object behind it is not a separate kind of workspace. It is the same workspace that `anthropic_workspace` manages.

What the beta type adds is `inference_data_privacy`, which attaches External Storage. Because both types refer to the same underlying workspace, any one workspace should be managed with one of the two types, not both.

The data source takes two arguments:

- `workspace_id` (String) is required and holds the ID of the Workspace.
- `betas` (List of String) is optional. Its values are sent in the `anthropic-beta` header in addition to the provider's own `betas`.

A minimal lookup therefore needs only the ID:

```hcl
data "anthropic_beta_workspace" "example" {
  workspace_id = var.workspace_id
}
```

Everything else in the schema is read-only. There are eleven such attributes: `archived_at`, `compartment_id`, `created_at`, `data_residency`, `display_color`, `external_key_id`, `id`, `inference_data_privacy`, `name`, `tags` and `user_profile_id`. Two of them, `data_residency` and `inference_data_privacy`, are nested attributes with schemas of their own. The `tags` attribute is a map of strings, and the remaining eight are strings.